The sampled flag in a request's `traceparent` header is preserved when the Claude API passes trace context to an MCP server connected through the Messages API's MCP connector or the Managed Agents MCP connector. With the flag off, the API still sends the `traceparent`, and the flag stays off. The server can use it to tell whether to record its own OpenTelemetry spans.